**Loading desktop extensions in a third-party Claude Desktop deployment**

Desktop extensions (`.dxt` and `.mcpb` files) do not load in a third-party (3P) deployment of Claude Desktop unless an administrator allows them, while outside such a deployment they load when nothing is configured. Even after they are allowed in 3P, users get only the extensions already installed and have no way to add new ones. The setting behind this is "Allow desktop extensions", the boolean managed-configuration key `isDesktopExtensionEnabled`, which defaults to `false` and has existed since version 1.2581.0.